Grace manages infrastructure for an agency with several customers. She edits the customer ID on an encryption key in Terraform, hoping to reuse it for a different customer, and the apply stops with an error partway through.

The field she changed is `user_profile_id` on the `anthropic_external_key` resource in the Anthropic Terraform provider. It binds the key to a user profile, which represents a customer, and it cannot be updated in place: changing it destroys and re-creates the resource. The API, however, refuses to delete a key that a workspace, active or archived, has as its `external_key_id`. For such a key the plan still shows a replacement, the apply fails at the delete, and both the key and the workspace stay as they are.

To serve another user profile, Grace declares another `anthropic_external_key` resource with that profile's ID.